**Language server support for Python, Go and Rust in Claude Code**

A Rust developer who wants Claude to receive live diagnostics in a Claude Code terminal session adds the rustup component `rust-analyzer` and then the plugin `rust-analyzer-lsp`. Go developers get the `gopls` binary through `go install`, and its plugin is `gopls-lsp`. For Python, the `pyright` package provides the `pyright-langserver` binary, which the `pyright-lsp` plugin uses. In each case the binary goes on the machine before the code intelligence plugin is installed.